**We have a dozen agents in Claude Managed Agents, each with its own fetch domain list. Can I set one rule above all of them?**

Yes. From October 20, 2026, organization admins who kept web fetch on could set allowed or blocked web fetch domains on the **Capabilities** page of the Claude Console, and the Managed Agents `web_fetch` tool began following those restrictions. The organization's list applies in addition to each agent's list. A URL must pass both the organization's list and the `allowed_domains` or `blocked_domains` list on that agent's `web_fetch` tool, and the same check covers a URL reached by a redirect. For example, if the organization blocks `example.com`, an agent that has `example.com` in `allowed_domains` still can't fetch it.